A camera rental shop's gear-recommendation agents run on one Docker host. Whoever set up the stack gave it its own project name and added a second Compose file for outbound traffic. The person handling the upgrade opens a fresh terminal that knows about neither.

Customized Docker Compose stacks of self-hosted Claude Managed Agents need variables exported in the terminal used for the upgrade's Compose commands:

- **`COMPOSE_PROJECT_NAME`** holds the custom project name, if the stack has one.
- **`COMPOSE_FILE`** lists every file when there are extra Compose files. The list includes `docker-compose.yml` itself and any `docker-compose.override.yml`.

With an egress file, the second export looks like this:

```bash
export COMPOSE_FILE=docker-compose.yml:docker-compose.egress.yml
```

The same terminal also needs `unset ANTHROPIC_BASE_URL ANTHROPIC_API_KEY ANTHROPIC_AUTH_TOKEN`.